In Anthropic's small-business plugin, the proposal-builder skill tells Claude to state the arithmetic behind a price: a per-unit figure from a comparable past job, multiplied by the new quantity, plus an allowance for any difference. Its example reads:

```
Comparable: Fairmount Commercial, Mar 2026 — 4 rooftop units, same scope.
            USD 14,200 total, USD 3,550 per unit.

This job:   5 units, one on a lower roof with harder access.
            5 x USD 3,550 = USD 17,750
            + USD 900 access allowance for the lower roof unit
            = USD 18,650
```

After reading this, the owner either agrees or adjusts one number.